With the Bash sandbox on in Claude Code, an agent that tries to renew an `ant` CLI sign-in by running `ant models list` itself can make matters worse: the renewed token can't be saved, which may force the user through sign-in again. When a Ruby SDK call (gem through at least 2.22.0) hits an expiry 401, the agent should hand the step to the user, asking them to enter `! ant models list` at the prompt.